A transaction coordinator named Luis follows a dozen home sales at once. Each one has its own status, papers waiting for signatures, a list of unfinished steps, and an agent asking when the payout will be settled. He wonders whether one tool in Claude could cover all of these.

According to its listing in the Claude marketplace, the BoldTrail BackOffice plugin is meant for this mix of work. The listing names three uses: tracking real estate transactions, sending documents for e-signature, and keeping checklists and commissions moving. All of this happens through the connected BoldTrail BackOffice integration.

The listed tools line up with those uses. Luis would see `create_transaction` for transactions, `create_signature_package` for e-signature, `add_transaction_checklist` for checklists, and `apply_commission_plan` for commissions.